# How to summarize a PDF with the Claude Files API in Ruby

This recipe uploads a PDF from disk with the Anthropic Ruby SDK and asks the model `claude-opus-5-6` to summarize it. Install SDK 1.64.0 or a newer release first, because the beta-free `client.files` interface used here depends on it. The variable `client` below is an Anthropic Ruby SDK client.

**Step 1. Upload the PDF.** Load the standard `pathname` library, wrap the path in `Pathname`, and give it to `Anthropic::FilePart` together with the content type.

```ruby
require "pathname"

file = client.files.upload(
  file: Anthropic::FilePart.new(Pathname("report.pdf"), content_type: "application/pdf")
)
```

The call returns an object, and `file.id` is the identifier that later requests use for the uploaded report.

**Step 2. Send a message that refers to the upload.** The ordinary `client.messages.create` method handles the request. One user message holds two content blocks: a `document` block pointing at the file, and a `text` block with the instruction.

```ruby
message = client.messages.create(
  model: :"claude-opus-5-6",
  max_tokens: 16000,
  messages: [{
    role: "user",
    content: [
      { type: "document", source: { type: "file", file_id: file.id } },
      { type: "text", text: "Summarize this document." }
    ]
  }]
)
```

Two `type` keys appear in the first block, and they answer different questions. The outer one, `"document"`, says what kind of content the block holds. The inner one, `"file"`, sits inside `source` and says that the content comes from a Files API upload named by `file_id`.